# How to fetch a telemetry destination from the Claude API with curl

This procedure reads one OpenTelemetry destination, the organization-level object that tells the Claude API where to deliver spans. It calls the Claude API directly at `api.anthropic.com`, using Retrieve a Telemetry Destination from the beta organization part of the API reference.

**Step 1: Have the destination ID ready.** The only path parameter is `destination_id`. It is a string, and destination IDs carry the prefix `tdst_`. Put yours in the shell variable `DESTINATION_ID`.

**Step 2: Decide on headers.** Two headers are accepted, and neither is mandatory. `anthropic-version` takes a string, and the value used here is `2026-10-21`. `anthropic-beta` takes an array of AnthropicBeta values; the command below leaves it out.

**Step 3: Send the request.** Pass your API key as a bearer token in the `Authorization` header:

```bash
curl https://api.anthropic.com/v1/organizations/telemetry_destinations/$DESTINATION_ID \
    -H 'anthropic-version: 2026-10-21' \
    -H "Authorization: Bearer $ANTHROPIC_API_KEY"
```

**Step 4: Read the result.** The example 200 response has eleven top-level fields:

| Field | Shape in the example response |
|---|---|
| `id` | string |
| `type` | `"telemetry_destination"` |
| `display_name` | string |
| `endpoint_url` | string |
| `header_names` | array of strings |
| `created_at`, `updated_at` | timestamps such as `"2019-12-27T18:11:19.117Z"` |
| `delivery_health` | object |
| `state` | object |
| `traces` | object |
| `workspaces` | object |

Checking that `type` equals `"telemetry_destination"` is a quick way for a script to confirm which kind of object came back.